Getting a pandas DataFrame of embedded articles into MongoDB starts with a connection to the database and collection in the Claude and MongoDB RAG notebook (Claude Cookbook, March 2024, Python). Existing records are deleted next, so anything already in the collection is removed. The DataFrame rows then become dictionaries, and a batch insert writes them to MongoDB. These four operations make up the tutorial's data ingestion step.

```python
db = mongo_client[DB_NAME]
collection = db[COLLECTION_NAME]
collection.delete_many({})
combined_df_json = combined_df.to_dict(orient="records")
collection.insert_many(combined_df_json)
```